`@anthropic-ai/claude-agent-sdk/sdk-tools` is the TypeScript Agent SDK path that exports input schema types for the built-in Claude Code tools, such as `BashInput` and `AgentInput`, for type-safe tool interactions. The `StructuredOutput` tool is absent from it. Claude Code builds that tool's input schema from the schema you pass to `outputFormat`, so no fixed type exists to export.

```typescript
import type { AgentInput, BashInput } from "@anthropic-ai/claude-agent-sdk/sdk-tools";
```